A non-lawyer with an unreviewed state filing needs to ask an attorney whether the filing is needed this year, which charter amendments or officer changes to reflect, and who should sign. The attorney also needs the entity, jurisdiction, filing type and due date; the last filing's date, fee and officer/director details; any doubts about officer accuracy or a changed registered agent or principal office; and the risks of stale officer information, a fee miscalculation, or a missed deadline triggering franchise tax or dissolution. Claude is directed to assemble all this as a brief by the entity-compliance skill of the corporate-legal plugin in `anthropics/claude-for-legal`.